Kenji knows that his Zoom App's overlay needs special handling on high-density displays, but he would like to keep writing his drawing code for a 1280 by 720 layout. The Layers API reference in the partner-built Zoom plugin, in Anthropic's knowledge-work-plugins repository, shows a pattern for this, needed because the Zoom Apps SDK's `drawImage()` does not directly support HiDPI image sizes.

```javascript
const dpr = window.devicePixelRatio || 1;
const canvas = document.createElement('canvas');
canvas.width = 1280 * dpr;
canvas.height = 720 * dpr;
const ctx = canvas.getContext('2d');
ctx.scale(dpr, dpr);
// ... draw at logical pixels ...
const imageData = ctx.getImageData(0, 0, canvas.width, canvas.height);

await zoomSdk.drawImage({
  imageData,
  x: 0, y: 0,
  zIndex: 0
});
```

Here `dpr` is the scaling ratio, falling back to `1`. The canvas is enlarged by that ratio, and `ctx.scale(dpr, dpr)` lets Kenji draw at logical pixels. The `getImageData()` call then captures the entire canvas for `drawImage`.